**Okay, say the Claude Code pilot went well and the launch hackathon is over. I'm wondering who keeps teaching people after that. Where does the ongoing training come from?**

It comes from inside the organization. In Anthropic's guide "Scaling agentic coding across your organization," the third rollout step is called "Scale through internal expertise." The guide says that as adoption grows, the pilot users, meaning the developers who first tried Claude Code, evolve into internal consultants. Eventually the organization reaches the point where it can run its own agentic coding workshops. Early adopters lead those sessions and create ongoing educational content inspired by what they learned themselves.